A wholesale coffee roaster has no accounting ledger connected and wants Claude's help with unpaid invoices. He suggests that something close enough is probably sitting in Drive. Anthropic's Small Business plugin rules out that move: its third tenant-scope rule says a missing data connector never falls back to a document store.

When there is no opportunity feed, no CRM or no ledger, the alternatives are web research where a public source exists, an upload, or a question to the owner. A missing connector never means "look in Drive for something similar." The rule guards against a specific failure, in which the `grant-rfp-writer` skill lacks an opportunity feed, falls back to a Drive belonging to a different company, and treats that company's notes as the owner's.

For the roaster, the way forward is to upload his invoice records or answer Claude's questions about them.